The reg-gap-analysis skill belongs to the privacy-legal plugin in Anthropic's claude-for-legal GitHub repository. It diffs a new or changed regulation against a team's current privacy policy and practice, then outputs two things: a list of gaps and a remediation plan with owners and dates. The skill is written for moments when something moves, and its own examples are a state passing a new privacy law, the ICO issuing new guidance, and the CPPA finalizing regulations. Like every output of the plugin, the result is a draft for attorney review, not a legal conclusion.